**Failing a change that is over 10% worse than the release**

Suppose every change to an MCP server should be rejected when its load figures slip more than 10% from the release. On the release, record a 30-second load run of the `search` tool with the MCP Inspector CLI:

```bash
mcp-inspector --cli <server> --method tools/call --tool-name search \
  --tool-arg query=mcp --load --load-duration 30 --format json > baseline.json
```

For each change, issue the same load and name the saved file and the budget:

```bash
mcp-inspector --cli <server> --method tools/call --tool-name search \
  --tool-arg query=mcp --load --load-duration 30 \
  --load-baseline baseline.json --load-max-regression 10%
```

The flags doing the work are `--load-baseline` for the file and `--load-max-regression` for the tolerance.